Auto-refreshing credentials for MCP servers and `environment_variable` secrets substituted at egress both come from vaults in Claude Managed Agents. Decide which vaults a session needs before starting it, because the API rejects any later update that tries to set them. The IDs, recognizable by their `vlt_` prefix, are listed in the optional `vault_ids` parameter, as in this Python call:

```python
session = client.beta.sessions.create(
    agent=AGENT_ID,
    environment_id=ENVIRONMENT_ID,
    vault_ids=[VAULT_ID],
)
```